**Process Street data set tools**

The Process Street integration for Claude offers five tools for data sets and the records in them:

```
listDataSets
listDataSetRecords
getDataSetRecord
createDataSetRecord
deleteDataSetRecord
```

The first is named for listing the data sets. The other four name data set records, using the verbs list, get, create and delete. The Claude marketplace listing for Process Street includes data sets among the things users can ask about and act on.